An administrator who opens the Data retention page in the Claude Console and finds nowhere to add an AWS KMS key should use the dropdown menu at the top of the page and pick **Organization**. The settings being sought, which Claude Platform uses for customer-managed encryption keys (CMEK), carry the heading **Encryption keys**. Their direct address is `https://platform.claude.com/data-controls/retention#encryption-keys`.